Revenue sits in the sales system, headcount in the HR system and expenses in the accounting system, and an analyst at a logistics firm spends his mornings stitching the three together in a workbook. He wants Claude to draw on one consistent set of numbers across all of them.

Aleph, a plugin in the Claude Marketplace, is described in its listing as plugging Claude directly into "a governed source of truth for clean, structured cross-system data from 200+ integrations". The listing names the kinds of systems covered: ERP (enterprise resource planning), CRM (customer relationship management), HRIS (human resources information system), spreadsheets, the data warehouse, and more. The analyst's sales, HR and accounting records correspond to the CRM, HRIS and ERP categories on that list. The figure of 200+ integrations is Aleph's listing's own claim.